**Nobody wrote down the chart digest from when our MCP tunnel was installed with Helm. Are we stuck?**

No, there are two ways forward for a Helm install of the Claude Enterprise MCP tunnel stack.

The first is to recover the value: use the MCP tunnel releases to find the version that you have installed and the digest that belongs to it. This suits you if you want to stay on the current version.

The second is to move on from the old digest by upgrading the install to a new release.